Switching a board-game rules explainer from signed AWS requests to a simple key was supposed to reduce setup. The developer assumed that the token-service permissions on the old role could be dropped, and now asks whether that is safe.

It is not. On Claude Platform on AWS, the Anthropic-operated Claude API accessed through AWS, every caller needs two AWS STS actions, `sts:GetWebIdentityToken` and `sts:TagGetWebIdentityToken`, whether it authenticates with SigV4 or an API key. The gateway calls STS as that principal to get a JWT, which it forwards to Anthropic. If either action is missing, the request returns a 403 `permission_error`, even with the `aws-external-anthropic` actions granted.

The short route is to attach `AnthropicReadOnlyAccess`, `AnthropicLimitedAccess`, or `AnthropicFullAccess`. Each of these AWS managed policies already contains both STS actions, and so does administrator access. He picks the one whose other actions match the app's work.